**Timeline: the life of a criteria file in the speed-to-lead skill**

Anthropic's Small Business plugin, found in the anthropics/knowledge-work-plugins repository on GitHub, keeps an owner's lead qualification criteria in `qualification.md`, a reference file of its speed-to-lead skill. The criteria pass through these stages.

**Before any criteria exist.** Claude skips the questionnaire and builds a draft from evidence: closed-won deals in HubSpot and paying customers in QuickBooks. The owner sees the draft and makes a single correction pass.

**When the criteria are written.** The entry records a Built date along with how many closed-won deals and customers informed it, plus an Updated line stating what changed. Four sections follow: Takes on (services, customer, geography, and a deal size floor if any), Does not take on, Hot signals beyond the defaults, and Refer out to. According to the skill, the exclusion and referral sections do most of the work.

**On every later run.** Claude reads the stored criteria before it asks anything. Repeating the interview would make a skill built for speed feel slow.

**When the owner overrides a sort.** An override is the owner correcting the category Claude gave an inquiry. Claude records the reason, as in the skill's sample entry:

```
Updated: 2026-08-09 — residential emergency now qualified, not out of scope.
         Ray: "they turn into commercial referrals more than I thought."
```

**When the same override happens twice.** At that point it counts as a criteria change and no longer as an exception. Claude updates the file so that the owner is not correcting the same sort every week.